**Q: No customer-managed key here, yet an older flagged message gives 503 every time. Claude Platform on AWS. What else could it be?**

Compare the date you sent the message with the date the workspace started using its safety data bucket. On Claude Platform on AWS, a Safety Cases API message read (a request to read a flagged message) can keep returning 503 for a message sent before the workspace began using that bucket.

If the message remains unreadable, switch to another way of investigating it. A workspace with a Case bucket may have the message's Transcript there, at the location in `transcripts[].object_key` of the Safety Case file. Without a Transcript, rely on your own logs. The Safety Case still needs a response within its 7 days.